Task 5 (Report Assembly) of the initiating-coverage skill in Anthropic's financial-services repository aims for professional institutional quality, described as "Indistinguishable from JPMorgan/Goldman Sachs." Its reasoning is that institutional investors making million-dollar decisions will read the report. The instructions call the report the final work product of a 6-10 hour equity research process and require it to be complete, comprehensive, professional, thorough and dense.